**How to Process Zoom Webhooks in the High-Volume Meeting Pattern**

The Zoom plugin for Claude, a partner-built plugin in Anthropic's knowledge-work-plugins GitHub repository, sets out an order of operations for webhook events in its "High-Volume Meeting Platform" use case.

**Step 1: Verify the signature.** Signature Verification is the first stage of webhook ingress. The rule is to check a webhook's signature before the durable write.

**Step 2: Write to the Durable Queue, then accept.** To cope with a webhook processor outage, accept a webhook only once it has been written to the queue. A related rule covers Zoom traffic in general: when backpressure control is needed, everything that touches Zoom is queued.

**Step 3: Project the event.** Projection Workers follow the queue and lead into the Meeting State Store. The projection is the system's view of meeting state as derived from events.

**Step 4: Replay after an outage.** The other half of the fallback for a processor outage is DLQ replay, which reprocesses messages held in the dead-letter queue (DLQ), the holding place for messages that failed processing.

**Step 5: Reconcile the gaps.** When event delivery is delayed or incomplete, reconcile meeting state from the Zoom REST API. If lifecycle events are missing, a scheduled reconciliation poller repairs the projection.

Steps 4 and 5 use two of the architecture's three recovery components, DLQ Replay and the Reconciliation Poller. The third is the set of Retry Workers.